A hotel front-desk supervisor is in the middle of another task when a colleague asks who is working next Saturday. Answering usually means leaving what he is doing, opening the scheduling app in another tab and searching.

The Planday integration for Claude, an early-access listing in the Claude marketplace, is aimed at this kind of interruption. According to its listing, it is meant to save time and streamline daily operations by bringing workforce insights into the workflow, so that users ask for what they need instead of switching tabs. The supervisor can type the Saturday question to Claude directly. The listing gives three illustrative examples of such requests: checking who is on shift on a given day, seeing an employee's remaining annual leave balance, and verifying an employee's working-time compliance before booking that person's next shift.